`prior_ncrs_found` is a required integer in the claude-for-manufacturing NCR (nonconformance report) contract that says whether a problem happened before. It counts the prior NCRs that the search found on the same part, defect, process or supplier, whatever value the `recurrence` enum holds. The two fields divide the work, since `recurrence` is the one that judges whether a fix held. One exclusion applies: an NCR whose part label failed the dataset's NCR-to-work-order check is left out of the count.